Omar is clearing out a prototype Artifact his team abandoned. Before he runs the removal, he has two questions: can he get it back if he changes his mind, and is the content already gone once the call succeeds?

The Claude Compliance API's Delete Code Artifact endpoint answers no to the first and not necessarily to the second:

```
DELETE /v1/compliance/apps/code/artifacts/{artifact_id}
```

It permanently deletes the Code Artifact along with all its versions, a destructive operation that cannot be undone. A 200 response means the deletion is initiated and the Artifact is claimed. Content removal completes asynchronously, so the 200 does not confirm that removal has finished. If Omar wants a copy, he should download it first, for example the current content from `GET /v1/compliance/apps/code/artifacts/{artifact_id}/content`.